**Retiring a script that shuts things off at a dollar amount**

To avoid surprises, a solo developer behind a crossword clue generator wrote a job that adds up estimated costs and disables the feature past a threshold. It drifts and needs constant fixing.

Claude Models on Google Cloud (Anthropic managed), the Claude API run by Anthropic and reached through a Google Cloud project, has this control built in. The Spend limits page in the Claude Console, at `platform.claude.com/spending/spend-limits`, shows the monthly cap of the organization's usage tier and allows setting lower limits.

A limit requires at least one recipient for spend limit emails. If none has been added, the Claude Console asks for one. Once a set limit is reached, requests return the spend limit error. Recent usage can take a few hours to count, so some requests may succeed, and be billed, past the limit.